A warehouse developer wants to chart stock levels that his MCP server already sends as a structured object, yet his app rebuilds the numbers from the tool's text. The TypeScript Agent SDK passes the object through. When an MCP tool returns `structuredContent`, the `SDKUserMessage` carrying its `tool_result` has a `tool_use_result` object with two members: `structuredContent` holds what the server sent, and `content` holds the `McpOutput` value.

```typescript
const result = message.tool_use_result as { structuredContent?: unknown } | undefined;
console.log(result?.structuredContent);
```

Results from subagents don't carry `structuredContent`, so the chart can't rely on it when a subagent made the call. On Claude Code v2.1.287 or later, a size cap can also leave a very large object off, with `structuredContentOmitted: true` set in its place.